**Getting Claude to review pull requests on github.com**

To have Claude comment on github.com pull requests, a Team or Enterprise owner opens the Claude Ship page in Organization settings, at claude.ai/admin-settings/claude-ship. There the owner flips the switch under Review, clicks "Turn on," and connects GitHub if prompted. Installing the Claude GitHub App comes next, followed by picking repositories and giving each one a trigger through the Review Behavior dropdown. The result is a working Code Review for Claude Code setup. Self-hosted GitHub Enterprise Server (GHES) repositories follow their own guide, and organizations with zero data retention can't enable the feature.